Whatever messages reach the Claude API in a compaction request end up inside the summary, and no setting exempts any of them. Protecting the newest turns from being summarized therefore means never sending them for compaction in the first place. The application divides its history in two, submits the earlier portion, and holds the later portion back to reuse word for word. The dividing position is the cut point, and the overall beta pattern is keep-tail compaction (`compact-2026-09-04`).